**Q: How soon after month end should recs be done, according to Anthropic's finance plugin?**

Within the close calendar deadline, which the reconciliation skill in Anthropic's finance plugin describes as typically T+3 to T+5 business days after period end. In that notation the number counts business days after the period ends, so the usual window is three to five business days. This is the "Timeliness" practice, the first of the skill's eight reconciliation best practices. The skill says "typically", so the range describes common deadlines, and the date a team works to is the one on its own close calendar.